A school office uses a Ruby app in which Claude fills in a row of classroom seats with pupils' names. Some seats are empty, and the developer has been marking them with the string "EMPTY" because he assumed every entry in a list of text had to be text.

In the Anthropic Ruby SDK, `nil?: true` is the option that makes a field of an `Anthropic::BaseModel` schema accept `nil`, and it also works inside the brackets of `ArrayOf[...]` and `HashOf[...]`. Writing `Anthropic::ArrayOf[String, nil?: true]` applies the option to the array's element type, so an empty seat can be `nil` in place of a made-up marker.

```ruby
class SeatRow < Anthropic::BaseModel
  required :names, Anthropic::ArrayOf[String, nil?: true]
end
```

The same form works with a nested model as the element type, as in `Anthropic::ArrayOf[Passenger, nil?: true]`.